# Troubleshooting: errors from on-demand compaction on the Claude API

On-demand compaction (beta `compact-2026-09-04`) summarizes a conversation into a signed `compaction` block that you send first in `messages` afterward. Both the compaction request and later requests carrying the block can fail. Read the message first, because most 400s say what to remove or resend. Some add an `error.details.error_code` beginning with `compaction_`; parameter errors have only the message.

**`compaction_signature_invalid` or `compaction_content_mismatch` (400).** The `signature` or `content` was altered after the API returned it. Send the block exactly as received.

**`messages.0.content.0.compaction.citations: Extra inputs are not permitted` (400).** The block gained a field, such as `citations: null`. Resend it without additions.

**`compaction_block_misplaced` (400).** Summarized messages still precede the block. Remove them.

**More than one block (400).** Keep only the newest.

**`compaction_nothing_to_summarize` (400).** `messages` lacks `user` or `assistant` content, as with an empty list. Include at least one such message.

**`requires anthropic-beta: compact-2026-09-04` (400).** The compaction request omitted the beta header.

**`compaction` is not an expected content block type (400).** A later request carrying the block omitted the header, although this message doesn't say so. Every request with the block needs it.

**Unanswered tool call (400).** The last `assistant` turn ends in a tool call without a result. Send the tool results, then compact.

**Thinking block `bound to a different conversation` (400).** On a model with preserved thinking, a thinking block in the compaction request failed the prefix check. Handle the error in code, then compact.

**529 `overloaded_error` with `compaction_unavailable`.** The server had a transient problem producing a block or reading one you sent back. Retry.